**Blockchain accounting in Claude Code: what the rollup skill needs**

Blockchain accounting workflows, ledger management and transaction analysis can be handled inside Claude Code through the official plugin from TRES Finance. Anyone who wants its help discovering and proposing rollup rules, which fold groups of repetitive sub-transactions into summary entries, must have the TRES Finance MCP connector, since the skill responsible lists that connector as a requirement. That skill lives in the plugin's `skills/` folder under the name tres-rollup-rules.